An internal tools developer is building a dashboard that shows which keys her company's Workspaces are allowed to use. Her first draft pulled IDs from a spreadsheet, which went stale after the last policy change.

In the Compliance API feed (`GET /v1/compliance/activities`), an `org_workspace_policy_updated` activity records an update to the organization's Workspace Policy. When its `external_key` field has the type `required_specific`, a Workspace that retains inference data must use a listed customer-managed key or one bound to its user profile. The list lives in `external_key.external_key_ids`, an optional array of strings holding the tagged IDs, in order, of keys that a Workspace may use and that are not bound to a user profile.

Her dashboard should label that array accurately: profile-bound keys are also permitted but are not in it. The `optional` and `required_any` types carry no such list, and `external_key` itself is included only when the organization is enabled for it.